**`CLAUDE_GATEWAY_PROXY_IS_EGRESS_BOUNDARY`**

`CLAUDE_GATEWAY_PROXY_IS_EGRESS_BOUNDARY=1` was added in Claude Code 2.1.277 (September 18, 2026) for the Claude apps gateway. It is meant for gateways whose only egress, meaning their only path for outbound traffic, is a forward proxy. With the variable set, every outbound request hands the hostname to the proxy, and the name is not resolved locally.

```bash
CLAUDE_GATEWAY_PROXY_IS_EGRESS_BOUNDARY=1
```